# Which tool span name should you look for?

The Anthropic SDK and the Claude API both emit OpenTelemetry spans for tool uses. All of them have the kind `INTERNAL`, and each name is a fixed prefix, a space, and the tool's name, as in `anthropic.tool_use bash`. The type of tool decides the prefix.

**Is it a server tool on the Messages API, or a tool from the Managed Agents agent toolset?** Search for `anthropic.tool_use <tool>`. The API runs agent toolset tools itself, with one exception: in a self-hosted sandbox, the environment worker runs them.

**Does the tool come from an MCP (Model Context Protocol) server?** Search for `anthropic.mcp_tool_use <tool>`. The name is used in three places:

* In the SDK, for a tool from an MCP helper that the Messages tool runner or the session tool runner runs.
* On the Messages API, for a tool from the MCP connector.
* On Managed Agents. There, a failed connection to the MCP server produces a span name without the tool name.

**Did your application define the tool?** Search for `anthropic.custom_tool_use <tool>`. It exists for each use that a tool runner runs, and the SDK is its only emitter. When the model asks for a tool that the application runs, such as a custom tool, the API emits no tool span.

**Where will an SDK tool span sit in the trace?** It attaches to whichever span is current in the application when the tool starts. In the Messages tool runner, that is `anthropic.messages.tool_runner`. With no current span, the tool span has no parent. Any spans that the tool's own code starts become its children.